Some upstream systems only push events and keep no addressable history, so an MCP server has no stream position to hand out. Clients of such event types cannot recover what happened while they were disconnected, and they resume from now on each reconnect or resubscribe. The MCP Events extension (SEP-3415, created 2026-10-05, status Final) allows this because replay is optional for each event type. The signal MAY appear in webhook payloads, poll results, `notifications/events/active` or `notifications/events/event`, and clients MUST NOT persist it or replay from it. Both the signal and the value the client sends back are `cursor: null`.